The Anthropic Privacy Center article "Can you delete data that I sent via API?" is about commercial products such as Claude for Work and the Anthropic API. It says that ad hoc deletion, meaning on-demand removal of particular data, is not supported for paid API customers. Consumer products fall outside its scope. Claude Free, Pro and Max, along with Claude Code when used by accounts from those plans, have separate guidance.